**Which runs has this session started?**

To answer that question in Claude Managed Agents, which is in beta, you can't request a collection of workflow runs, because the API has no endpoint that returns one. A workflow run is a single execution of an agent-written program that coordinates many agents. Its state has to be derived on the client: go through the session's events, such as `workflow_run.created` and `workflow_run.status_ended`, and build your own list of runs from them.